**A single boot-time `HEAD` request from an older Claude apps gateway**

An egress firewall in front of a Claude apps gateway running Claude Code earlier than v2.1.227 could see one outbound `HEAD` request when the gateway booted. Blocking it did no harm, since the host process paid no attention to the reply, and the request held neither credentials nor a body. It didn't occur at all if an mTLS client certificate or a proxy variable like `HTTPS_PROXY` was set in the environment. The destination host was `ANTHROPIC_BASE_URL` if set and `https://api.anthropic.com` otherwise, and the path was `/api/hello`.